**Q: A teammate archived one of our bot accounts last week, and now it's missing when I list service accounts through the Claude API. Is there any way to see it again in the listing?**

Yes. The List Service Accounts endpoint (`GET /v1/organizations/service_accounts`, in the Claude API's beta organization API) leaves archived service accounts out by default, because its optional boolean query parameter `include_archived` defaults to false. Set `include_archived=true` to bring them into the results:

```bash
curl "https://api.anthropic.com/v1/organizations/service_accounts?include_archived=true" \
    -H 'anthropic-version: 2026-10-21' \
    -H "Authorization: Bearer $ANTHROPIC_API_KEY"
```

The bearer value here has to be an OAuth access token with the `org:admin` scope. Despite the variable's name, an Admin API key is not accepted.